`CLAUDE.md` is the file that tells Claude Code about a codebase's conventions. Running `/init` generates it from the repository:

```
/init
```

Once the file exists, the team adds its conventions, its test commands and any directories that should be avoided. Generating and then extending `CLAUDE.md` is the recommended fix when Claude Code does not follow the way a codebase does things.